`anthropic-java-bedrock`, in the `com.anthropic` group, is the only platform artifact that the Anthropic Java SDK needs for Amazon Bedrock, whichever endpoint is used. It is installed beside `anthropic-java`. The choice between endpoints is made in code. `BedrockMantleBackend` is for `bedrock-mantle`, and `BedrockBackend` is for the `InvokeModel` API on `bedrock-runtime`.

```java
// InvokeModel API on bedrock-runtime
AnthropicClient client = AnthropicOkHttpClient.builder()
    .backend(BedrockBackend.fromEnv())
    .build();
```